Calling a Claude API endpoint that requires a beta fails with HTTP 400 when that beta has not been enabled for the caller's organization. Which beta is missing can be read from the error message, where the beta value is named. This failure is identified by the code `organization_not_enrolled_in_beta`, and its details type is `BetaOrganizationNotEnrolledInBetaErrorDetails`.